In code review, a pull request for a crossword-clue generator adds a helper that decorates model names. It sticks a prefix on the front and appends `@` plus a date, because its author assumed that a cloud-hosted Claude needs a special format. The generator runs on Claude Models on Google Cloud (Anthropic managed), the Anthropic-operated Claude API reached through a Google Cloud project.

The reviewer should ask for the helper to be deleted. On this platform, model IDs are the Claude API's own, with no prefix and no `@` date separator. The generator can keep the plain strings:

```text
claude-sonnet-5-6
claude-opus-5-6
```

This rule is about the Anthropic-managed offering. Vertex AI, also called Claude Models on Google Cloud (Google managed), is a separate, Google-operated offering with its own request format, so examples written for it are not a guide here.